`strictKnownMarketplaces`, the managed allowlist of plugin marketplace sources in Claude Code, permits a user's addition only when the source matches an entry exactly. Three entry kinds are exempt: owner-wildcard `github` entries (`"<owner>/*"`) and the regex-matched `hostPattern` and `pathPattern` entries. For the git-based types `github` and `git`, exact matching extends to the optional fields. The `repo` or `url` must be identical, `ref` must be identical or undefined on both sides, and `path` must be identical or undefined on both sides.